Disabled thinking on Claude Sonnet 5 has a side effect on tool use. Adaptive thinking is on by default for this model in the Claude API, and a request switches it off with this setting:

```text
thinking: {type: "disabled"}
```

In that mode, Claude Sonnet 5 is less inclined to call tools or to consider running a search. An application that depends on tool calls and keeps thinking off should compensate with an explicit nudge toward tool use, placed in the system prompt.